During the spring rush, a wedding-planning app's lead developer chose to skip one security measure in the company's Claude organization and recorded that he was fine with the exposure. His co-founder agrees it may have been sensible, but she wants to look over each such choice herself.

Security posture on Claude Platform marks that decision with the status `accepted_risk`: someone accepted the risk of not meeting a security control. The Compliance API Activity Feed records the attestation update, and a rule in the company's security information and event management (SIEM) system can alert on the stored activity so that a second person reviews the decision:

```sql
type == "org_security_control_attestation_updated"
AND status == "accepted_risk"
AND actor.type != "system_actor"
```

The last condition drops automatic changes, such as a `lapsed` attestation, which keep the `status` without being an acceptance. The query is in no particular language and needs translating for her SIEM.